**Q: We sell clothing through Shopify from a couple of locations. Will the inventory planner just add everything up into one number per product?**

A: Not by default on either count. The inventory-planner skill in Anthropic's Small Business plugin totals stock across locations only if the owner sells from one pool. Otherwise stockouts happen per location, and a combined total would hide them. On products, the skill measures velocity, the rate at which units sell, at the variant level instead of the product level. Its example is a shirt that sells fine in medium and never in XL: at the product level that shirt looks healthy, so the numbers belong with each variant.